**Worked example: from questions to gap check in the doc-coauthoring skill**

Suppose a user is writing a decision doc with Claude under the doc-coauthoring skill from Anthropic's anthropics/skills GitHub repository, and work is starting on the core proposal. Four steps of the skill's Stage 2 come before any prose is drafted.

Claude first announces that work on the core proposal is beginning and asks 5-10 specific questions about what it should include. The questions come from the context gathered earlier and from the purpose of this part of the document. Claude tells the user that shorthand answers are fine, or that they can just indicate what's important to cover.

Brainstorming follows. The skill calls for 5-20 numbered options, with the count depending on how complex the section is. Claude looks for context the user shared that might have been forgotten and for angles nobody has raised yet. Say it lists twelve options; it ends by offering to produce more.

Next is curation, in which Claude asks which points to keep, remove or combine and requests short justifications. The user might answer in the style of the skill's own examples:

- "Keep 1,4,7,9"
- "Remove 3 (duplicates 1)"
- "Combine 11 and 12"

A reason such as "duplicates 1" helps Claude learn the user's priorities for later sections.

The last step before drafting is the gap check. Working from the points the user selected, Claude asks whether anything important is missing from the core proposal.